A Claude Cowork user stuck on a real task can drop in and work through it with a champion, one of the organization's peer adopters, at sessions held weekly or biweekly; these are office hours. An administrator has a different need: seeing how many people in each department finished Claude Cowork training and which teams could use more help. Turning the training into courses that can be tracked in a learning management system meets that need, and the practice is called LMS integration.